The Zoom Probe SDK produces two outputs: a diagnostic stats stream and a final report. As the probe-sdk skill in the Zoom plugin for Claude models it, these outputs feed a UI gating decision, meaning the choice the interface makes about letting the user proceed. That decision has three possible outcomes, which are allow join, warn, or block.